A product lead for a support-ticket sorter worries that postponing a configuration change to save money will make the labels worse. The plan is to hold an effort switch and a new tool until just after compaction, the point where the Claude API summarizes a long conversation, because both changes break the prompt cache.

Anthropic's triage-agent test on Claude Sonnet 5 with the 5-minute cache speaks to this. Accuracy averaged 14.2 of 20 labels in each of three arms: no changes, changes made mid-session, and changes made on the first request after the first compaction. Cost per session differed, at $0.81, $0.95 and $0.75 USD respectively. In that test, moving the changes from mid-session to the compaction boundary lowered spend and left average accuracy where it was, which supports the lead's plan to defer them.